A platform engineer at a logistics firm reviews agent jobs each week with three questions: does this one have a spending cap, has it been shelved, and can people message it while a slow tool is still working? She has been asking each team in chat.

The session object in Claude Managed Agents (beta API), returned by Create Session (`POST /v1/sessions`), answers all three:

- `budget` is the session's enforced spend ceiling, or null when no budget is set. Omitting `budget` at creation makes an uncapped session.
- `archived_at` is the date-time when the session was archived, and null if it was not.
- `async_tools` says whether the agent can keep working and respond to messages while its tool calls run.

At creation, `async_tools` defaults to disabled and is supported on select models. With `enabled`, creation fails if the model does not support it.